`organization_id`, the optional query parameter that selects a child organization on the Download Plugin Version Archive endpoint of Anthropic's Plugins API (Claude Enterprise only), fails in two ways. A value that is neither a UUID nor an `org_`-prefixed ID returns a 400. A well-formed value returns a 404 if the organization is not a child of the key's parent organization, or if the Plugins API is not available in that organization.